Claude, as deployed at the live event ticket marketplace StubHub, is connected to the company's internal systems through a RAG pipeline. RAG stands for Retrieval-Augmented Generation. According to Anthropic's StubHub case study, the pipeline pulls three kinds of information for customer support: real-time knowledge base data, customer details and order context.